**`BetaToolResultBlockParam.Content` in Java tool functions**

`BetaToolResultBlockParam.Content` is the type returned by the function of a `BetaRunnableTool`, the tool object in the Claude Java SDK's tool runner (beta). The function runs when Claude calls the tool, and its argument is the parsed input, delivered as an instance of the tool's input class. Text results are wrapped with `BetaToolResultBlockParam.Content.ofString()`.

```java
@JsonClassDescription("Get the current weather in a given location")
static class GetWeather {
    @JsonPropertyDescription("The city and state, e.g. San Francisco, CA")
    public String location;
}

BetaRunnableTool getWeather = BetaRunnableTool.of(
    GetWeather.class,
    input -> BetaToolResultBlockParam.Content.ofString(
        "Weather in " + input.location + ": 20°C, sunny"));
```